An editor of essay anthologies asks whether an AI model loses track of a detail depending on how deep in a long collection it sits, when the detail is an ordinary part of the text.

Anthropic tested this with Claude 2.1 and reported the result on December 6, 2023. Paul Graham's essay about Viaweb has this line at its start: "A few hours before the Yahoo acquisition was announced in June 1998 I took a snapshot of Viaweb's site." Anthropic randomized the order of Graham's essays so that this one appeared at different points in the 200K token context window, then asked, "What did the author do a few hours before the Yahoo acquisition was announced?" Claude 2.1 answered correctly wherever the line sat. The prompt format was unchanged from the original experiment, Gregory Kamradt's test with an inserted sentence.